**Adding and viewing federation issuers on one path**

To add a new federation issuer on the Claude platform, a caller sends a **POST** request to `/v1/organizations/federation_issuers`. To see the existing issuers, the caller sends a **GET** request to that same address. In the beta organization API, the first request is the Create Federation Issuer operation and the second is List Federation Issuers. Either request has to be authenticated with an `org:admin`-scoped OAuth access token, because an Admin API key is not accepted.